**Q: My understanding is that with no CPT connector configured, the procedure-coding skill still suggests CPT codes but marks them as unverified. Accurate?**

Accurate. According to its README in anthropics/healthcare, when no `cpt_codes` connector is configured, the Claude for Healthcare procedure-coding skill proposes CPT codes from model knowledge. It flags those codes as pending verification against the user's licensed CPT source, so a coder should check each one there. The README calls this the same posture as the standalone `cpt` skill. The fallback does not extend to HCPCS Level II codes: those require the `hcpcs_codes` MCP connector, and the skill will not propose them from memory.